The Features Overview page in the Claude Platform documentation lists the platform's features. Two details accompany every feature on that list: what it is for and where it is available. The page's address is `https://platform.claude.com/docs/en/build-with-claude/overview.md`, a URL that returns Markdown when read with `curl` or a web fetch tool.